**Three comparisons in a hillclimb report, and their reference points**

Improvement is always relative, and the `hillclimb/v2` schema for `state.json` (the file from which `report.html` is rendered) records several comparisons between variants, the successive versions under evaluation. The baseline is the first element of the `variants` array.

| Field | What it compares | Reference point | Origin |
|---|---|---|---|
| `diffs.incremental` | Files | The previous variant, vN-1 | `change.patch` |
| `diffs.cumulative` | Files | The baseline | Recomputed from snapshots |
| `paired` | Scores | The baseline | Per-case deltas |

Both diff arrays hold entries of the form `{ rel_path, unified_diff }`. To see what round 4 alone changed, read `incremental` on `v4`. To see everything that separates `v4` from the starting point, read `cumulative`.

The score comparison is nested first by split and then by metric: `{ [split]: { [metric_id]: PairedDelta } }`. A `PairedDelta` takes each case present in both variants, subtracts the reference's mean across reps from the variant's mean, and puts a confidence interval over those differences. Its `significant` field is true when the interval excludes zero.

Two separate fields affect how a change looks on the page. The `better` field on a `Metric`, either `"higher"` (the default) or `"lower"`, gives the direction that delta colouring follows. The `significant` flag gates heat-tinting of cells, so a difference within noise is drawn neutral. Its figures still remain in `paired`, where they can be audited. A metric that counts mistakes therefore needs `"better": "lower"`, and even then its cell stays untinted unless the paired delta is significant.